Dana, who administers an Enterprise plan for a logistics company, is preparing an internal list of which automated Claude features are stable and which may still shift. An engineer has asked where unattended, cloud-run coding jobs belong on it.

Those jobs are cloud scheduled tasks in Claude Code, formerly routines, and Dana should list them as research preview. That status holds on Enterprise plans too: their behavior, limits, and API surface may change, so engineers who build on them should expect that.

A different status applies to cloud scheduled tasks in claude.ai chat and Claude Cowork. On Enterprise plans with Chat and Cowork unified turned on, those are generally available. Dana's list therefore needs two rows: preview for Claude Code, and generally available for chat and Cowork once that unified setting is on.